**What JSON should I expect when a Get RBAC Role request to the Claude API succeeds?**

The documented HTTP 200 example for `GET /v1/organizations/rbac_roles/{rbac_role_id}` has six top-level fields: `id`, `created_at`, `display_name`, `source`, `type` and `updated_at`. The top-level `type` is `"rbac_role"`.

```json
{
  "id": "rbac_role_016J8xVtKpDq3Wy9ZmN2hR4s",
  "created_at": "2024-10-30T23:58:27.427722Z",
  "display_name": "Project Editor",
  "source": {
    "type": "built_in"
  },
  "type": "rbac_role",
  "updated_at": "2024-10-30T23:58:27.427722Z"
}
```

This body is a `BetaRBACRole` object, the return type of this beta endpoint. Only Claude Enterprise organizations have access to the RBAC Roles API that the endpoint belongs to.